**Clicking a website link in HTML that Claude wrote**

Click a link to a website while previewing an HTML file from Claude in Cowork, and Claude Desktop sends it to your browser. Some links need confirmation first, such as one leading to a Claude page or one with a very long address. You then see the full address and choose between staying in the file with Cancel and going to the site with Open link. Deployments that use an organization's own model provider work the same way. Earlier Claude Desktop versions may differ.